**Change review: perimeter rules for a Claude Tag Google Cloud identity**

*Proposal under review.* Claude Tag will use a Google Cloud identity connection (workload identity federation with a short-lived token) and act as a service account. The projects are inside a VPC Service Controls perimeter that restricts the APIs involved. The plan has three items:

1. Add the ingress rule for `sts.googleapis.com` today and review the pool providers afterward.
2. Add the ingress rule for `iamcredentials.googleapis.com`, allowing the federated identity.
3. Create a key for the service account as a fallback.

**Item 1: reverse the order.** The checks belong before the token exchange rule is added. Confirm that Claude's workload identity provider has its attribute condition, which decides the tokens it accepts. Confirm also that every other provider in the pool's project accepts only tokens you trust.

**Item 2: approved, with a note on its reach.** This rule lets the federated identity ask for credentials for service accounts in the service account's project. The limit on which ones it can act as comes from IAM, so review those grants. The rule admits the identity from any network, and a person who steals its credentials isn't stopped by the perimeter.

**Item 3: rejected.** Don't create keys for a service account that Claude acts as. Both the rule in item 2 and the rule for calling the Google API accept the identity from any network, so the perimeter wouldn't block someone with stolen credentials.

**Question for the author.** Is the fallback meant for BigQuery alone? Claude Tag's BigQuery connection is the stored-key alternative to a Google Cloud identity. It covers that one Google service only, so it can't replace the identity for other APIs such as `storage.googleapis.com`.